After enabling prompt caching on a customer-refund agent, an engineer calculates that 62% of its input tokens are read from the cache. The bill dropped, so the team considers the work finished, but nobody knows whether 62% is a healthy figure.

Anthropic's data from a full day of real traffic offers a yardstick for agent loops on Claude Platform. The median loop read 84% of its input from the cache. The top 10% of loops, whether coding or not, read 94% or more. Deep in a task, a well-built loop pays full price on under 1% of its input.

Below about 80%, the advice is to look for something breaking the cache. The refund agent's 62% falls well under that line, so the engineer's next step is to find what is preventing cache reads. Afterward, 84% is the typical figure to compare against.